Everything on the checklist passes for a chess-coaching app on Claude Platform: the right token is in place, stray environment variables are gone, the requests respect the limits, and a day of waiting changed nothing. Still, all flagged chats return 404.

At this point the cause may sit at the organization level. When every Safety Cases API message read (a request to read a flagged message) keeps returning 404, there are two possibilities to raise with the Anthropic account team. One is that Anthropic hasn't turned on message reads for the organization. The other is that the organization no longer has Anthropic's approval to turn off Anthropic Human Review. The developer should contact the account team and name both. Any open Safety Case still needs a response within its 7 days, so he investigates from a Transcript or his own logs meanwhile.